Code that reads the first content block of a response as the answer can pick up the wrong block after moving from Claude Haiku 4.5 to Claude Haiku 5.5. Adaptive thinking is enabled by default on the newer model, so one or more `thinking` blocks may come ahead of the text without the request having asked for them. Position is unreliable here; the dependable way to find a block is its `type` field.